# Troubleshooting: web pages built with Claude Code look wrong

**Symptom.** Claude Code finishes a frontend task, but in the browser the layout is off, and you spend several rounds describing what you see.

**Likely cause.** Claude has no means of looking at the result. A human engineer asked to build a website without access to a browser would probably not produce something good-looking either. The missing piece is verification, a way for Claude to check its own output. The Claude Code team calls verification its number one tip, because quality improves markedly when Claude closes the feedback loop on its own and keeps iterating until the output is right.

**Fix A: install the Claude Code Chrome extension.** It is available for Chrome or Edge at code.claude.com/docs/en/chrome. With a browser to use, Claude can iterate on the site until it looks right. The Claude Code team uses the extension every time they work on web code.

**Fix B: work in the Claude Desktop app.** The Desktop app bundles the ability to start web servers automatically and test them in a built-in browser.

**Choosing between them.** If you run Claude Code in the CLI or in VS Code, the Chrome extension lets you set up something similar to what the Desktop app bundles. Otherwise, use the Desktop app directly.

**If the project is not a website.** The principle carries over, but the tool changes with the domain. Bash commands, test suites and simulators are all forms of verification alongside browser testing, and the team's advice is to invest in the kind that fits your work.